# Questions and answers: first-time plugin setup in Claude Code

Claude Code plugins come from marketplaces, which are catalogs you add before installing.

**Why does my organization's GitHub Enterprise Server marketplace fail with a policy error?**

Your organization has restricted marketplace sources. An admin needs to add a `hostPattern` for the GitHub Enterprise Server (GHES) host.

**I added that GHES marketplace from claude.ai and got a GitHub access error. Is it the same problem?**

No. The access error on claude.ai means that your own GitHub Enterprise account isn't connected yet.

**On Windows, there's a `git` in my current folder. Why does Claude Code say `Command 'git' not found or is in an unsafe location (current directory)`?**

Claude Code searches your `PATH` for `git` and refuses one found only in the current directory. Install Git for Windows so that `git` is on `PATH`, open a new terminal, check that `git --version` prints a version, and rerun `marketplace add`.

**What does `Plugin "<name>" not found in marketplace "<marketplace>"` mean?**

After `/plugin install <name>@<marketplace>` or `claude plugin install <name>@<marketplace>`, it means that your machine's copy of the catalog has no plugin by that name. A marketplace you haven't added can trigger it too. Follow the step in the message if it names that cause. Otherwise run `claude plugin marketplace update <marketplace>`, and add the marketplace if it prints `Marketplace '<marketplace>' not found`.

**Why is the Discover tab in `/plugin` empty?**

An empty **Discover** tab is one symptom of a plugin or marketplace that Claude Code can't find, read, or trust. Related messages can also appear later on the **Errors** tab of `/plugin`.